A statistician used one laptop for two logins in her old desktop research tool: a personal one and one belonging to a consulting client's team. She would like both sets of projects in a single place. At claude.ai/move-claude-science, work from another account or organization used in the standalone Claude Science app on the same computer can be added to Claude too.

It doesn't always work. Some organizations' work can't be added to another. She also may not be able to add work from a Team or Enterprise organization that she has left or that she uses with a different login. Where adding is possible, the copy follows the settings of the account or organization she adds it to, so she must make sure she is allowed to move it before uploading the client team's projects.